**Q: Hi all! We've got three servers hooked up through the MCP connector, called `example-mcp`, `billing_tools` and `localhost:8080`. We're about to swap in Claude Opus 5.6. Should I worry about any of those names?**

Worry about the third one. With the MCP connector, Claude Opus 5.6 rejects some server names with a 400 error, and `localhost:8080` is one of them: it contains a colon.

The other two can stay. Short names built from ASCII letters, digits, hyphens, and underscores need no change, which covers both `example-mcp` and `billing_tools`.

Rename `localhost:8080` to something in that same style before you switch models. If you later add a name that falls outside that pattern, send a test request to Claude Opus 5.6. A failing request returns a 400 error that gives the naming rules.